Session `metadata` in the Linear × Claude Managed Agents bridge quickstart (`managed-agents/linear` in anthropics/claude-quickstarts) tells the bridge where to reply:

```
metadata: {linear_session_id, linear_org_id}
```

It does not prove that the bridge created the session. Anyone holding credentials for the same Anthropic workspace can start a session on the same agent and fill both keys with values of their own choosing. A webhook handler that trusted those keys would post that person's text into a Linear issue using the bridge's token. Comparing `session.agent.id` and `session.environment_id` is a useful first filter and nothing more, since agent IDs are not secrets.